**Troubleshooting: the review log shows `denials=3`**

*Applies to:* the read-only review agent in the Claude Cookbook recipe "Build a scheduled repository reviewer", built on the Claude Agent SDK for Python.

*Symptom.* The summary line that the recipe's `report()` function prints shows a non-zero denial count. The recipe's recorded first run looked like this:

```
RUN-1 session=2d83a97b-27ff-403e-a067-2fb5b6474d9b subtype=success turns=10 denials=3 cost_usd=0.0278 tools_attempted=Glob,Read,StructuredOutput
VERDICT: concerns
```

*Is the run broken?* No. That run finished with `subtype=success` in 10 turns, attempted `Glob`, `Read` and `StructuredOutput`, and reported one finding for each planted defect, although other runs can split a defect into several findings. The summary line always carries session, subtype, turns, denials, cost and a de-duplicated tool list, with `cost_usd=n/a` if no cost was reported. The verdict comes next, followed by each finding that has a string `id`, `file` and `summary`.

*Cause.* The recipe confines reads with a `PreToolUse` hook, a function that runs before a tool call and can deny it. Two kinds of call land in the count:

- A root-anchored Read such as `/app/config.py`. The hook denies it and the agent retries with a path inside the repository.
- A Glob pattern with brace expansion, such as `**/*.{py,md}`.

The count depends on which paths and patterns the agent tries first, so a run may show no denials at all.

*When to act.* Denials are not free, because the retries they cause are spent inside the turn budget that `max_turns` sets. For a repository whose reviews lean on brace patterns, change the hook so that it expands the braces and applies the same checks to every expansion rather than rejecting the whole pattern.